With athletedata, a fitness plugin in the Claude marketplace, a user asks about their training in plain language and Claude answers from that user's own numbers. The plugin's listing says these answers cover training load, fitness, fatigue and form, and also how each of those measures is trending. The numbers come from the apps that the plugin connects.